**Q: How should body text be coded in PptxGenJS under the fsi-strip-profile skill?**

All body text goes in bullets, never paragraphs. The skill, from Anthropic's investment-banking plugin in anthropics/financial-services, wants one textbox per slide section holding every bullet, because separate textboxes per bullet cause alignment issues. Pass an array to `slide.addText`, where each item becomes a bullet:

```javascript
slide.addText(
  [
    { text: 'Headquarters: Austin, Texas; Founded 2003', options: { bullet: { indent: 10 }, breakLine: true } },
    { text: 'Segments: Automotive (85%), Energy (10%), Services (5%)', options: { bullet: { indent: 10 } } }
  ],
  { x: 0.45, y: 0.95, w: 4.5, h: 2.6, fontSize: 11, fontFace: 'Arial', valign: 'top', paraSpaceAfter: 6 }
);
```

Here `bullet: { indent: 10 }` controls indentation, with smaller values being tighter, and `paraSpaceAfter: 6` sets the space after each paragraph in points.